**Q: So I've got some Claude Managed Agents hooked up to MCP servers, and I'm pulling them into Terraform to have a look. What can I actually see about the MCP side of their tools?**

The Anthropic Terraform provider's `anthropic_beta_agents` data source describes an MCP toolset at `items.tools.mcp_toolset`, which has three read-only attributes. The server's name is in `mcp_server_name`, a String. An attributes list called `configs` holds entries that each have `name`, `enabled` and `permission_policy`. Finally, `default_config` is the resolved default configuration for all tools from an MCP server, and it exposes `enabled` (Boolean) and `permission_policy`.

In both `configs` and `default_config`, `permission_policy` is the permission policy for tool execution, with the nested attributes `always_allow`, `always_ask` and `auto`. The provider is in public beta, so breaking changes may come.